Listing an unready tool as deferred is fine for a small fixed tool set, but not when search can discover and call it before it works. In that situation a Claude API application omits the tool until it is usable. It then adds the definition to `tools` with `defer_loading: true` and announces it through a `tool_addition` block in a `role: "system"` message (beta `mid-conversation-tool-changes-2026-07-01`), which leaves preserved thinking undisturbed on models such as Claude Fable 5.2. The condition that triggers this rule is the presence of the tool search tool in the request.